# Worked example: sharing Cowork plugins from a GitHub repository

Priya has written three plugins (packages that extend what Claude can do in Cowork) and wants two colleagues to use them without publishing anything to the public catalog. A Git repository that contains plugin packages can act as a Cowork marketplace, so she keeps the packages in a GitHub repository named `acme/cowork-plugins`.

**Checking the host.** GitHub is supported for a marketplace that a person adds themselves, and so is GitHub Enterprise. Had Priya used GitLab or Bitbucket, a public repository there would also have worked.

**Adding it.** Each colleague opens the Plugins page under **Customize > Plugins**, selects **Add marketplace**, and enters the repository's address. Either of these forms is accepted, the second being a shorthand for GitHub:

```
https://github.com/acme/cowork-plugins
acme/cowork-plugins
```

**Installing.** Priya's three plugins now appear next to plugins from other marketplaces, and her colleagues install them exactly as they would any other.

**Checking the size.** By default, a marketplace repository archive can be up to 512 MB, a marketplace you add can hold 1,000 plugins, and you can add 25 marketplaces. Priya's repository archive is 40 MB with three plugins, and one colleague had four marketplaces already, which makes this the fifth. All three numbers are within the limits.

**Staying current.** A week later, Priya adds a fourth plugin to the repository. One colleague selects **Check for updates** on the marketplace to pull the latest plugins. The other turns on **Sync automatically** to avoid checking by hand.